A Rust program can read organization-level rate limits through the Anthropic Rust SDK, but it finds no method for updating them at that level. Reading is a `GET /v1/organizations/rate_limits` request that yields `Page<BetaOrganizationRateLimit>`; the beta call is `list`, given `RateLimitListParams`, on `client.beta().organization().rate_limits()`. Updating a rate limit is available for workspaces alone, so code that needs `update` goes through `client.beta().organization().workspaces().rate_limits()`.

```rust
// Organization level: list only (org_params: RateLimitListParams)
client.beta().organization().rate_limits().list(org_params).await;

// Workspace level: update (ws_params: RateLimitUpdateParams)
client.beta().organization().workspaces().rate_limits().update(ws_params).await;
```